**Q: We've got an internal `lookup_order` function. If I tell Claude about it through the API, does Anthropic need access to our code to run it?**

No. With tool use in the Claude Messages API, you send only a description of the function: a tool definition whose `input_schema` lists its parameters. When Claude wants the function, its response contains a `tool_use` block holding the tool name and arguments. Your own application reads that block and executes the call.

```python
tools = [
    {
        "name": "lookup_order",
        "description": "Get the status of an order by its order number.",
        "input_schema": {
            "type": "object",
            "properties": {
                "order_number": {"type": "string", "description": "The order number"}
            },
            "required": ["order_number"],
        },
    }
]
```

Pass this list as `tools` to `client.messages.create` in the Anthropic Python SDK. A tool like this is called a client tool, because execution happens on your side.